`clear_at: "next_user_message"` makes a Messages API `role: "system"` message turn-scoped. Its text renders (the model receives it) only while no `role: "user"` message comes after it in `messages`. A user message made up solely of `tool_result` blocks counts under this rule, the same as typed input. The setting is in beta behind the header `mid-conversation-system-clear-at-2026-08-21`.

```json
{
  "role": "system",
  "clear_at": "next_user_message",
  "content": "Request independent reads in one turn."
}
```